# Four edits to a refused request, judged one at a time

A request to `claude-opus-5-6` on the Claude API used `speed: "fast"`, listed `fallbacks`, set `output_config.effort` and had no `thinking` field. It was refused with a token under the `fallback-credit-2026-07-01` beta, which a retry on a fallback model can redeem. This Python code edits the request body as a dictionary:

```python
import copy

def build_retry(refused, fallback_model):
    retry = copy.deepcopy(refused)
    retry["model"] = fallback_model
    retry.pop("fallbacks", None)
    retry.pop("speed", None)
    retry["thinking"] = {"type": "disabled"}
    return retry
```

**New `model`.** Allowed. It belongs with `max_tokens`, `stop_sequences`, `stream`, `metadata` and `service_tier`, which are free to differ.

**No `fallbacks`.** Required, because a retry must not contain that field.

**No `speed`.** Allowed. Fast speed may be dropped, may stay only if the fallback model has fast mode, and may never be introduced on the retry.

**Disabled `thinking`.** Allowed, because the refused request omitted `thinking`. This permission lapses when the retry also leaves out a field that the fallback model rejects, an option that comes with `server-side-fallback-2026-07-01` tokens.

The top-level effort is copied as it was, but on the Claude API, Claude Platform on AWS and Microsoft Foundry it could be changed, added or removed. That freedom doesn't apply to a token from a message thread, or to a retry that must also leave out `thinking` or `output_config.task_budget`.

The deep copy preserves what has to match: `system`, `messages`, `tools`, `tool_choice`, `cache_control`, `output_config`, `mcp_servers`, `context_management` and `container`, plus `thinking` outside its exceptions. Matching happens after parsing, so reordered keys or new whitespace are harmless. Earlier turns in `messages` keep their `thinking`, `redacted_thinking` and `connector_text` blocks, which the API handles itself.